**Can I get my seniors signed up on Claude for Teachers? Some of them are already over 18.**

No. Claude for Teachers is for educators only, and student accounts aren't part of it, whatever the student's age. A student over 18 who uses Claude is governed by Anthropic's Consumer Terms of Service instead of the K-12 terms.

The Consumer Terms of Service also apply to you whenever you use Claude outside your work as an educator. If your district has set up a Claude for Teachers organization, your use of Claude inside that organization falls under the K-12 terms that the district accepted.